The Usage page in Claude's Settings lists the expiration dates of purchased usage credits, the pay-as-you-go balance for Pro, Max, and Ultra subscribers. Anthropic also sends an email before purchased credits expire. These dates matter for credits bought on or after December 7, 2026, which generally expire 12 months after purchase, although dates may vary in certain countries. Credits bought before that date don't expire.